**How to handle citations when drafting with `/ip-legal:cease-desist --send`**

The cease-desist skill belongs to the ip-legal plugin in Anthropic's claude-for-legal repository on GitHub. When it drafts a cease-and-desist letter, it gives Claude three rules about legal authority, and the reviewing attorney can work through the draft with the same rules in mind.

**Assume nothing is verified.** A `[CITE:___]` placeholder is unverified, and so is any cite taken from a template or from authority someone provided, until a citator check has been run on it. Confirm on a legal research platform that each cite is good law before the letter is sent. The skill's stated reason is that a fabricated or misquoted citation in a sent assertion letter creates professional responsibility exposure.

**Read the tags and keep them.** Each citation carries a label showing where it came from, and Claude is instructed to preserve it. The labels are:

- `[Westlaw]`
- `[CourtListener]`
- `[Descrybe]`
- `[user provided]`
- `[model knowledge — verify]`
- `[web search — verify]`

Begin with the last two, since citations whose tags are flagged `verify` get checked first.

**Decide what happens when research comes up short.** The rule called "No silent supplement" applies when a configured research tool returns few or no results for an authority that the draft needs. Claude is told to report what was found and stop, and not to fill the gap from web search or model knowledge without asking. The user then chooses among four options: broaden the query, try a different tool, accept web search results with tags, or leave the placeholder in the draft.